**A paging loop that does not carry over to groups**

A developer syncing an access review spreadsheet has a working loop for the Activity Feed of Claude Platform's Compliance API, built on `after_id`. She now needs users, groups and roles, and the same loop does not fit.

The directory, project and session endpoints paginate with an opaque `page` token in place of `after_id` and `before_id`. That set covers organizations, users, roles, role permissions, groups, group members, projects, project attachments, local and remote sessions, and session messages.

Each response supplies a `next_page` value, which goes into the `page` parameter of the following request exactly as received. A malformed token draws HTTP 400 `invalid_request_error`, the same status and type as a malformed `after_id` or `before_id`, with a message specific to the endpoint. Her sync needs a second loop that passes `next_page` through unchanged.